**Why a chart in a PDF gets no citation**

Suppose a report sent to the Claude API as a PDF contains both paragraphs and charts stored as images, and an app wants references for every claim in the answer. Written sentences can be referenced by page, but the charts cannot serve as citation targets for now. This does not mean that they are skipped, since images in the file do get processed. The restriction belongs to the citations feature for PDF documents on current Claude models such as `claude-sonnet-5-5`, which at this time cites text content only.